**Can a project on Google-managed Claude ever skip opting in to EFS and still use the Cyber Verification Program?**

Yes, in one case. If your organization has a data retention exemption that covers the Cyber Verification Program, a project on Claude Models on Google Cloud (Google managed) doesn't need to opt in to Enterprise Frontier Safeguards (EFS, in beta). The exemption is Anthropic's authorization to use Claude Fable or Claude Mythos models under Legacy ZDR, and it has to cover the program specifically, so ask your Anthropic account team to confirm. Without such an exemption, follow the EFS path with the account team's setup guide: set up your buckets and opt the project in. On that path the program must also be on for the project.